ZoomInfo's connector for Claude has five tools that concern audiences, engagements and go-to-market (GTM) context. The audience tools are `browse_audiences` and `get_audience`, and the engagement tool is `browse_engagements`. For GTM context there are `get_gtm_context` and `update_gtm_context`. ZoomInfo's Claude marketplace listing says any result set can be saved as an audience in ZoomInfo.